**From delivery method to `/status` label**

Each way of delivering managed settings to Claude Code has its own label in `/status`, printed in parentheses after `Enterprise managed settings` on the `Setting sources` line. Settings from claude.ai or a gateway show as `(remote)`. MDM or OS policy shows as `(plist)` or `(HKLM)`, and the user-writable registry fallback as `(HKCU)`. A `managed-settings.json` file gives `(file)`, the drop-in directory `(drop-ins)`, and the two together `(file + drop-ins)`. An application that launches Claude Code and supplies settings produces `(parent process)`. A `policyHelper` executable named by the selected MDM or file source produces `(helper)`.